**When the Claude Compliance API's user preferences endpoint shows no instructions for a member, can I conclude that the member never saved any?**

Not reliably. On January 5, 2027, the user preferences endpoint, which is in beta, began withholding the saved instructions of some members. The change affects some of the members who were part of a domain claim, or who started moving their personal account's data into an organization. Through the endpoint, those members look as if they have no instructions. Asking them to save fresh instructions won't change the result, because affected members continue to appear empty even after they save new ones.